Memory versioning in Claude Managed Agents supplies three capabilities: an audit trail, point-in-time rollback and point-in-time redaction. All three come from one mechanism in memory stores, the public beta feature for text documents that persist across sessions. Whenever a memory (one text file in the store) is mutated, an immutable memory version with a `memver_...` ID is recorded. Since every mutation produces one, a developer has a history to review and specific points to roll back to or redact.